A deploy gets blamed for an incident, yet the metric moved before that deploy went out. When the start time came from a chat thread instead of data, the usual explanation is that people misremembered it, so the timeline is rebuilt from the first bad minute in the metric. Preventing this mistake is why onset is fixed from metrics before any thread is opened, and why every deploy, flag ramp, config template change and infra rollout in the preceding 2 hours is collected from the `deploys` and `flags` histories. That procedure is the first check in the deploy-rollout reference of Anthropic's On-Call Kit.